**A detail screen with an empty conversation panel**

The internal review screen for a screenplay-feedback service shows each safety record on the left and the related conversation on the right. The left side fills in, while the right stays blank, because the developer expected the record to include the dialogue.

With Enterprise Frontier Safeguards (EFS, in beta), a Safety Case doesn't carry that text. It holds identifiers and details such as status, timestamps, policy categories, any enforcement action taken, and references to the related Transcripts. The same limit covers all Safety Correspondence: Safety Cases, Safety Notices, and the customer's Safety Case Responses never contain prompts or responses.

The right panel needs a second step. The tool follows the Safety Case's references to the Transcripts, the readable copies of prompts and responses, which are delivered to the same bucket as the Safety Cases.